**Does Claude start a new memory file for every session, or can it change one that's already there?**

It can edit an existing file. In the Claude Cookbook tutorial "Memory & context management with Claude Sonnet 4.6" (May 22, 2025), Claude uses the memory tool's `str_replace` command to update notes that it keeps under `/memories`. The log of such a call looks like this:

```
Memory tool: str_replace /memories/review.md
Result: File /memories/review.md has been edited successfully
```

That call appears at the end of the first session, a review of a multi-threaded web scraper. It appears again in the second session, a completely new conversation about an async API client. Claude keeps editing the same `review.md` across both sessions.